"Commit eval" is the option that `/claude-api hillclimb` recommends when a run ends and the eval and flow directory are still uncommitted. The workflow improves a Claude-powered app round by round against a fixed eval, and the harness change it sends to a pull request is only half the value. The other half is that the team can re-baseline on the next model without rebuilding the eval. The two other options are "commit eval + transcripts" and not committing. All three are presented with fresh file and size counts, since several rounds of output now exist.